Elena plans weddings and likes a separate Zoom calendar for each couple, so that fittings and tastings do not mix with her other work. Her developer needs to make one when a booking arrives, change it along the way and throw it out after the big day.

The calendars group of the Zoom Calendar API covers that cycle with four operations, as listed in the Calendar reference of the Zoom plugin for Claude in the anthropics/knowledge-work-plugins repository:

```
POST   /calendars            Insertcalendar
GET    /calendars/{calId}    Getcalendar
PATCH  /calendars/{calId}    Patchcalendar
DELETE /calendars/{calId}    Deletecalendar
```

A POST to `/calendars` (`Insertcalendar`) creates a new secondary calendar. The other three use the calendar's identifier, `calId`, in the path. `Getcalendar` retrieves the specified calendar and `Patchcalendar` updates it. `Deletecalendar` deletes a calendar owned by a user, which is the final step once the wedding is over.